A developer at a call-center software firm throttles outgoing Claude requests with a number that someone hard-coded long ago. Nobody remembers whether it counts requests or tokens.

The configured figures, each with its label, are available from the Claude API endpoint `GET /v1/organizations/rate_limits`. Every entry in the response has a `limits` array holding the limiter values that apply to its group. Each object in the array has two fields. `type` is a string naming the limiter type, for example `requests_per_minute` or `input_tokens_per_minute_cache_aware`. `value` is the number configured for that limiter type.

To replace the constant, she finds the entry for her model, looks through `limits` for the object whose `type` is `requests_per_minute`, and feeds its `value` to the throttle. Those two limiter names are examples, so her code should tolerate other `type` strings.